Stock landscapes and blank rectangles appear in service-grid tiles when Canva autofills an email template, and the variation thumbnails do not render in chat. For those reasons no Canva design may be generated for an email row, not even a single one. Offers like "I'll generate the email template just to give you a visual reference" or previewing a found template break the rule too. These findings and the text-only email rule come from the gotchas file of Anthropic's social-content-engine skill (small-business plugin).